**Q: Where's the release channel setting for Claude Desktop in the admin console? And what about our devices that use only an MDM profile?**

In the admin console, open **Organization settings**, go to the **Telemetry & updates** page, and set the **Release channel**. One exception applies: a device with an MDM (mobile device management) profile that sets only app-behavior keys needs the `releaseChannel` key in that profile, even if it also has the admin console.

For any other configuration with no bootstrap server and no admin console, such as an MDM profile that sets the inference provider, put `releaseChannel` with the rest of that configuration. The values are `stable` (the default) and the slower `staggered`, and the key has no effect on Linux or Microsoft Store installs.